**The shape of the "Claude with Amazon Bedrock" course**

Claude Academy offers a course titled "Claude with Amazon Bedrock". It opens with a course introduction and an overview of Claude models, then moves through eight subject areas in this order: working with the API, prompt evaluations, prompt engineering, tool use, Retrieval Augmented Generation, features of Claude, the Model Context Protocol and agents.

The first subject area, "Working with the API", contains eight lessons. It begins with accessing the API and making a request, continues with multi-turn conversations, system prompts, temperature and streaming, and finishes with controlling model output and structured data. A quiz listed at 3 minutes closes this part, and the lesson that follows it is "Prompt evaluation".

At the other end of the course sits "Agents". Its lessons show Claude Code in action and then turn to enhancements with MCP (Model Context Protocol) servers, parallelizing Claude Code and automated debugging. Two lessons concern Computer Use, one introducing it and one on how it works, and the part ends with the qualities of agents.

Assessment is spread across the course in 8 quizzes. Seven of them each follow a subject area: the API, prompt evaluations, prompt engineering, tool use, Retrieval Augmented Generation, features of Claude and the Model Context Protocol. The eighth is the final assessment quiz, which comes after the "Agents" lessons; that part has no topic quiz of its own. The quiz on working with the API is numbered 1 of 8. The course also has a completion badge.